# Credential encryption in self-hosted Claude Managed Agents: a short lesson

When a self-hosted Claude Managed Agents server runs with `store.backend: postgres`, the credentials that it stores end up in the database, and an encryption key protects them there.

The key is `store.credentials_encryption_key`: 32 random bytes, encoded in base64. It is an *environment only* setting, meaning that you supply it as `CMA_STORE__CREDENTIALS_ENCRYPTION_KEY` and that the server won't start if it appears in the settings file. The Docker Compose and Kubernetes installs set it. Losing or overwriting your only copy loses the credentials that it encrypted.

A second variable, `CMA_STORE__CREDENTIALS_ENCRYPTION_KEYS_RETIRING`, serves key rotation. It holds earlier keys, which the server can still use for decryption. It is also environment only, and it needs the current key to be set.

The encryption key is one of three values without defaults that `postgres` demands. The others are the connection string `store.database_url` and the server API key `server.api_key`, which you may omit only if `auth.refuse_server_api_key` is `true`.

The encryption key has an exception too:

```yaml
store:
  backend: postgres
  allow_unencrypted_credentials: true
```

With this setting, whose default is `false`, the server can start with no key, and it then writes credentials to the database in plain text. Four situations cancel the exception, and each requires a key anyway:

1. The database had a key at any point.
2. The deployment uses Docker Compose.
3. `git.allowed_hostnames` is set.
4. OAuth credentials are stored with no secret manager.

On Kubernetes, the Secret that holds the server's keys must contain a `CMA_STORE__CREDENTIALS_ENCRYPTION_KEY` entry, which may be empty.